TRES Finance offers six cost basis strategies, which are the methods an organization can choose for costing its crypto assets. They are FIFO, LIFO, AVG, MAX_GAINS, MAX_LOSSES and FIFO_IMPAIRMENT. The tres-cost-basis skill in the TRES Finance plugin for Claude Code has Claude present all six to a user whose organization has no strategy configured yet.